Rate limiting errors are a risk to keep in mind when you set up automated testing of a prompt for Claude, because API rate limits apply. The guidance in Claude Academy's course Claude with Google Cloud's Vertex AI is to let the evaluator begin with between 1 and 3 requests at once, and to go higher only when no such errors appear. The setting being kept low at the start is the evaluator's concurrency.